Shutterstock appears in the Claude Marketplace on claude.com as a plugin that can be added to Claude. According to its listing, the plugin lets users search and download premium images, videos, music and sound effects for any project. The listing carries the tagline "Spark ideas with Shutterstock" and calls the experience "fast, simple, and ready to use."